**Frontend and backend are separate GitHub repos. Do I need two Claude Managed Agents sessions, one per repo? Also planning to attach a big pile of test fixtures as individual files.**

One session is enough for both repos. Managed Agents supports multiple GitHub repositories per session, each attached as a `github_repository` resource (resources are the files, repositories and memory stores attached to a session).

The fixtures do have a ceiling: a session accepts at most 999 file resources. Each of those is a `type: "file"` entry that references an upload from the Files API by its `file_id`. Count your fixtures before building the request, since 1,000 separate files is already one more than a single session can hold.